A language-exam provider runs three agent environments on Kubernetes, each in a namespace of its own. Everything that manages sandboxes was shut down for an address change ahead of an upgrade from 0.16.0. The new settings have just applied, and the developer needs to bring things back in the right order.

In self-hosted Claude Managed Agents, each environment's dispatcher, the component that manages sandboxes, is started by scaling its deployment to one replica:

```bash
kubectl -n cma scale deployment cma-dispatcher --replicas=1
```

Run the command once per environment, three times in this case. Replace `cma` with that environment's namespace and leave the rest untouched. Wait until the proxy or address settings have applied before running it, since changing them under a running dispatcher can delete sessions' files. Your own workers and your clients come back last, after the dispatchers.